A percentile can be reported only when enough tasks have been measured to show it. For a team that wants the 90th-percentile wait of its Claude API workload below 10 seconds, the size of the timing data therefore needs checking before any result is judged. The metric and percentile are not chosen afresh, since the team's own phrasing, "p90 under 10 s", already fixes them. `/claude-api latency-optimize` handles a stated target in this way.